**`PostToolUse` hooks and `onFailure: "block"`**

`PostToolUse` is the Claude Agent SDK hook event that fires after a tool call succeeds. Because the tool has already run, `onFailure: "block"` (`on_failure="block"` in Python) can't stop it. When the callback fails, Claude receives the failure as feedback and still reads the tool's original output. A timeout differs: Claude reads the original output with no failure feedback. The option needs TypeScript Agent SDK v0.3.317 or later, or Python Agent SDK v0.2.177 or later.